Whether an attempt produced something gradable determines where an eval runner for a Claude app records it. A gradable case becomes a JSON object in `results.jsonl`, with its entire conversation saved as `traces/<id>_rep<k>.json`. An attempt that broke down earlier has no score to store, and it stays visible because the `/claude-api build-eval` report lists each variant's errors beside its number of cases. Those attempts are written one per line to the `errors.jsonl` sidecar.